**Does the Safety Case clock skip weekends?**

*I put a reminder at seven business days from when I first opened the case. Is that right? And can we amend our answer if we learn more afterwards?*

Move the reminder earlier. The window is 7 calendar days, so weekends count, and it runs from the Safety Case's `created_at`, regardless of when you first looked at it.

Amending isn't possible. A response tells Anthropic what your investigation found, and through the Safety Cases API (in beta, part of the Compliance API) it is a single request. That request closes the Safety Case, and the response can't be changed later. Finish reading the flagged messages and settle on your determination before you send it.